**`xargs` handling in `claude -p` and `dontAsk` mode**

`claude -p` and `dontAsk` mode in Claude Code were improved in version 2.1.348, released December 15, 2026, for a case involving `xargs`. When a permission rule allowed a program but did not allow it to be run through `xargs`, Claude began running the program directly. Before the improvement, Claude gave up in that situation.